**How to start a design with the Moda plugin for Claude**

Moda is a plugin from the Claude marketplace for creating slides and designs. Getting from nothing to a revised design takes four steps.

1. **Connect Moda.** The connection comes first in the order that Moda gives, which is to connect, add a brand, and then create.

2. **Add your brand.** Moda presents its output as on-brand work, and the brand is added before designs are requested. Four of the plugin's tools carry the `brand_` prefix: `brand_create`, `brand_list`, `brand_show`, and `brand_update`.

3. **Ask Claude for a design.** Requests are written in ordinary language. Moda's marketplace listing suggests three to try:
   - "Turn this sales call into a follow-up deck"
   - "Make three Meta ad concepts in our brand"
   - "Create a one-page PDF from this brief."

   The second of these refers to "our brand," which is the brand added in step 2.

4. **Revise the result.** Two methods are available. You can edit any element of the design yourself, or you can ask Claude to rework the design as a whole. Moda says that each layer remains under your control, in the manner of Figma or Canva.

As for prerequisites, Moda's listing states that design skills are not needed to use the plugin.